**Standalone and supercharged: two ways the code-review skill runs**

The code-review skill lives at `engineering/skills/code-review/SKILL.md` in the Engineering plugin of Anthropic's repository anthropics/knowledge-work-plugins. Its job is to review code changes for security, performance, correctness and maintainability. It describes two modes: standalone, which always works, and supercharged, which applies when the user has connected tools. The skill refers to those tools by placeholders such as `~~source control`.

| Setup | What the skill has Claude do |
|---|---|
| Standalone, no connectors | Review a pasted diff, a PR (pull request) URL or files the user points to |
| `~~source control` connected | Pull the PR diff automatically from the URL, and check CI (continuous integration) status and test results |
| `~~project tracker` connected | Link findings to related tickets, and verify that the PR addresses the stated requirements |
| `~~knowledge base` connected | Check the changes against team coding standards and style guides |

The review itself belongs to standalone mode. With nothing connected, the skill calls for a security audit (OWASP top 10, injection, auth), a performance review (N+1, memory leaks, complexity), correctness checks (edge cases, error handling, race conditions) and style checks (naming, structure, readability). It also calls for actionable suggestions with code examples.

Each connector adds information from outside the diff. Source control supplies the diff and the state of CI, the tracker supplies tickets and requirements, and the knowledge base supplies the team's own standards.